**Q: Is the Legal plugin's /brief skill just a morning summary thing?**

The morning summary is only half of it. In Claude Cowork, the `/brief` skill that comes with the Legal plugin is used in two ways. Daily mode sorts your morning into one short memo covering what's due today, what's new, and what's urgent, and it is the mode you put on a schedule. Topic mode is on demand: when a specific question lands, such as whether a feature change reopens a review you wrote in January, you run `/brief` on that one question and get a cited answer. Both modes belong to the same skill, so one setup serves both.